The starting configuration of the Chief of Staff breakout in Anthropic's agent-sdk-workshop, set in `config.py`, enables five components. Three of them are tools: `schedule`, `knowledge` and `memory`. The other two are sub-agents, helper agents to which the main agent can delegate work: `summarizer` and `writer`. Participants then change this selection and run the agent to see how its output differs.